**Q: We take payments through Stripe and Square, and I never know whether the payouts line up with my books. Does the month-end close packet show that anywhere?**

A: It does, on the Reconciliation sheet. The month-end-prep skill in Anthropic's small-business plugin lays out ledger deposits side by side with processor settlements from PayPal, Shopify, Square or Stripe. The sheet has seven columns:

- Date (Ledger): the ledger deposit date
- Amount (Ledger): the ledger deposit amount
- Processor: PayPal, Shopify, Square or Stripe
- Date (Processor): the processor arrival date
- Amount (Processor): the processor net payout
- Delta: the ledger amount minus the processor amount
- Status: the reconciliation result for the row

Because Delta subtracts the processor figure from the ledger figure, a negative number means the ledger amount is smaller than the net payout.